**Reading the whole skill file before installing**

So that installing a community legal skill brings no surprises, the user can read the skill's entire `SKILL.md` definition file first and make the install decision afterward. Selecting "view full SKILL.md" on a search match directs Claude to fetch the file and display it complete. This preview is Step 4 in the workflow of `registry-browser`, a skill of the Legal Builder Hub plugin in Anthropic's GitHub repository anthropics/claude-for-legal.